# Decision guide: managing long-running work in Claude Managed Agents

When a session in Claude Managed Agents (beta) runs for a long time, four different needs tend to come up. A session is one run of a stored agent configuration. Pick the feature by the problem you have.

**A slow tool call holds everything up.** Use async tools. Setting `async_tools` when you create the session lets the agent carry on working, and reply to messages, while slow calls are still in progress. Your client takes on a matching duty: answer each call as its event arrives.

**Your backend must react when a session changes state.** Use webhooks, which remove the need to poll. Register the endpoint in the Console and check the HMAC on incoming deliveries. Expect a thin payload, and plan for the receiver to make a follow-up fetch for the full information.

**The work has to be revised until it meets a standard.** Use outcomes, a loop in which the agent iterates on work graded against a rubric. Your client sends a `user.define_outcome` event, a grader assesses the result, and `span.outcome_evaluation_*` events report on the evaluation.

**A person wants to see what happened.** Use the Console session viewer. No code is involved: it presents the transcript along with per-tool stats, cost and threads. Adding `?event={event_id}` to the link points a colleague at one specific event.

| Need | Where you act |
|---|---|
| Keep working during slow calls | Session create, `async_tools` |
| Get notified | Console, webhook endpoint |
| Grade against a rubric | Event, `user.define_outcome` |
| Inspect by eye | Console session viewer |